**AI Features for Zoom Meetings: The Basic Design**

Anthropic's knowledge-work-plugins repository on GitHub has a partner-built folder, and one entry in it is the Zoom plugin, a Claude plugin for planning, building and debugging Zoom integrations. Under the plugin's general skill is a use-case guide titled "AI Integration". Its subject is the construction of real-time AI features for Zoom meetings on top of real-time media streams, and it names four areas: live transcription, sentiment analysis, meeting summarization and intelligent automation.

The design has three stages. A Zoom meeting is the origin of the media. The middle stage is either RTMS, which gives real-time access to the meeting's media, or a bot SDK; this stage supplies audio, video and transcript. The last stage is an AI/ML pipeline, which receives that material and processes it.

Two of the plugin's skills correspond to the middle stage. The `rtms` skill is marked as primary and covers real-time media access. The `zoom-meeting-sdk` skill, in its Linux form, is the one listed for meeting bots.

Before building, a developer needs three things according to the AI Integration guide. The first is RTMS access or the Meeting SDK (Linux), which provides the way into the meeting. The second is an AI/ML service, for which the guide lists OpenAI, Azure or a custom service. The third is real-time processing infrastructure. The first prerequisite offers a choice between two routes, matching the two skills, while the second fills the final stage of the architecture.